**Won't Claude remember the tool call it just asked for?**

*I assumed that after Claude requests a tool, I could send back only the result, since it made the request a second ago.*

That assumption is wrong. Claude doesn't store conversation history between API calls, so managing the message history is your job, and this holds in tool-enabled conversations too. Keep a `messages` list in your own code, add each turn to it, and send the complete history along with the tool result. That includes the assistant message in which Claude asked for the tool. In Python:

```python
messages.append({
    "role": "assistant",
    "content": response.content
})
```

Tool conversations use more complex message formats, but the principle of maintaining the complete history yourself stays the same.